To confirm that tests pass and see their coverage, Claude can request `pytest && coverage report`. To get a project's dependencies in place and produce a build, it can request `npm install && npm run build`. The developer's application runs either line in its persistent shell session and hands back the results. Both are common development workflow patterns for the bash tool in the Claude API.